Customers of a home-brewing supply shop chat with a recipe advisor built on the Messages API. Its developer judges answer quality by reading twenty chats at random, and she wants a test set drawn from real conversations instead.

Claude's OpenTelemetry traces can be used to build evals from real traffic. Five Anthropic partners mention evaluation in their descriptions: Amazon CloudWatch Omni, Arize AI, Databricks, Langfuse and Splunk. Any other platform that accepts the OpenTelemetry Protocol (OTLP) can also receive the traces.

The content mode matters here. The default, Metadata only (`metadata_only` in the SDK), leaves out prompts and responses. Full content (`content` in the SDK) includes them, so she can read whole conversations. She sets the mode when configuring the SDK or adding a destination. The chosen platform stores that content under its own access and retention settings, which she should check.